**Nudging Sonnet toward asking**

*Using Claude Sonnet with a restaurant search tool that requires a city. It sometimes picks one itself. Any way to get a question instead?*

Prompt it to think before it outputs a tool request. Claude Sonnet has two possible reactions when the user's message leaves a required tool parameter unfilled: it might ask the user, or it might infer a reasonable value. Asking happens especially under that think-first prompting. The inferred outcome can still occur, and none of this behavior is guaranteed, particularly for more ambiguous prompts and less capable models. These tendencies describe the Sonnet family in the Claude API, not a single version. Claude Opus, by comparison, is much more likely to notice the missing city and ask.